**So Anthropic's on-call Claude only starts working when an automated alert fires, correct?**

Not correct. Sachin Malhotra's August 18, 2026 article describes two triggers besides alert monitoring for the Claude Tag on-call agent on Anthropic's Continuous Integration (CI) team. A member of the CI team can report an issue in the on-call Slack channel, as happened when a colleague reported roughly 44 missing tests. Also, anyone in the company can open an incident through an internal page. If it is marked as a CI infrastructure incident, a Slack channel is provisioned for it and the on-call Claude picks it up. Malhotra's key takeaway is that the alerting process is deterministic, while on-call escalation has both deterministic and agentic paths.